**Who pays when Claude Code goes through an LLM gateway**

To find out who is charged for Claude Code requests sent through an LLM gateway, look at the credential the gateway passes on to the provider. Whoever owns that credential is billed per token. Examples include an organization's Anthropic Console account or, if the gateway routes there, its account on Microsoft Foundry, Amazon Bedrock, or Google Cloud's Agent Platform. This billing applies to traffic sent while a gateway credential variable or `apiKeyHelper` is active.